# Timeline of a Modernization in the Code Modernization Plugin

The `modernize-status` command of Anthropic's Code Modernization plugin follows a fixed sequence when it recommends a next step, and each stage leaves files that it can inspect.

**Before anything exists.** The recommended command is `/code-modernization:modernize $system --source <path to the code>`. It asks what the person wants and starts preflight. The intent stage's `INTENT.md`, written by `/code-modernization:modernize`, records those wishes.

**1. Preflight** leaves `PREFLIGHT.md`.

**2. Assess** leaves `ASSESSMENT.md` and `ARCHITECTURE.mmd`.

**3. Map** leaves `topology.json`, `TOPOLOGY.html`, `*.mmd` files and `extract_topology.*`.

**4. Extract-rules** leaves `BUSINESS_RULES.md` and `DATA_OBJECTS.md`.

**5. Review** applies when rules are flagged for a person. `RULE_REVIEWS.json` shows how many flagged rules have been decided (confirmed, wrong, or needs discussion) and how many remain open.

**6. Brief** needs approval. Its file, `MODERNIZATION_BRIEF.md`, contains an approval block, and the status command checks whether that block is signed.

**7. The brief's Phase 1 command** is where building begins. It is `transform`, `uplift` or `reimagine`.

**8. Verify** covers whatever was built.

**9. Harden** comes last in the order. Its artifacts are `SECURITY_FINDINGS.md` and `security_remediation.patch`.

For every stage, the status command records whether the listed artifacts are present and when each was last modified.